Last month a service replaced the token on a Claude Tag Bundle credential that it had added itself, and this month the same update is refused. A change that someone made in claude.ai in between can explain this. The Claude Tag API, a beta for Claude Enterprise organizations only, loses the ability to rotate a credential's secret when such a change turns the credential read-only, which shows as `read_only` being `true`.